**Getting a storage ID for an S3 bucket in Python**

Later steps of the Enterprise Frontier Safeguards (EFS, beta) storage setup refer to your bucket by an ID that Anthropic assigns at registration. A Python script obtains it by describing the bucket (provider type, AWS account, name and region) in one Admin API call, then reading `storage.id`; `storage.status.type` reports the status. The SDK method is `create` under `client.beta.organization.external_storage`, and the call requires an `org:admin` access token:

```python
client = anthropic.Anthropic()

bucket = {
    "type": "aws",
    "account_id": "111122223333",
    "bucket_name": "acme-claude-retention",
    "region": "us-east-1",
}

storage = client.beta.organization.external_storage.create(
    display_name="Claude retention",
    provider_config=bucket,
)

print(storage.id, storage.status.type)
```